**Root `.claude/settings.json` for worktree sessions**

The repository root's `.claude/settings.json` supplies `Read` deny rules to Claude Code worktree sessions. When a session started in `packages/api/` creates a worktree, the working directory there is the worktree root, so `packages/api/.claude/settings.json` does not load. `additionalDirectories` is not missed, because sibling packages are already reachable, but the deny rules need this second copy:

```json
{
  "permissions": {
    "deny": [
      "Read(./**/dist/**/*)",
      "Read(./**/build/**/*)"
    ]
  }
}
```